**Q: My understanding is that the termination-review skill in Anthropic's employment-legal plugin only flags things the employee did, like filing a complaint or taking leave. It doesn't look at our side of the record, does it?**

It does. Three default high-risk flags concern the employer's own conduct.

Thin documentation applies to performance terminations. Without a PIP (performance improvement plan), written warnings or documented feedback, the skill sees a "Why now?" problem. The comparator flag asks whether someone else is doing the same thing without being terminated, which signals disparate treatment. The contract/handbook promise flag asks whether the offer letter, the handbook or any other writing promises a process that isn't being followed, which signals breach.